Eight major vulnerability categories is the detection count that one Claude plugin's marketplace listing gives. Among them are `os.system()` command injection, risks from Python pickle deserialization, and cross-site scripting (XSS) vectors such as `innerHTML` and `dangerouslySetInnerHTML`. The listing also names `eval()` and `new Function()` usage, unsafe calls to `child_process.exec()`, and command injection in GitHub Actions workflows. The plugin making this claim is Security Guidance.